**Q: What's the smallest `tools` entry that keeps everything on my MCP server available to Claude after leaving the 2025-04-04 beta?**

Two fields, the type and the server's name:

```json
"tools": [
  {"type": "mcp_toolset", "mcp_server_name": "example-mcp"}
]
```

With the deprecated `mcp-client-2025-04-04` header, a Model Context Protocol (MCP) server that had no `tool_configuration` exposed all of its tools. The equivalent after migrating the MCP connector (beta) to `mcp-client-2025-11-20` is an MCPToolset, meaning an `mcp_toolset` object, with neither `default_config` nor `configs`. The toolset itself still has to be added, since a Messages API request in the current format pairs `mcp_servers` with a matching `mcp_toolset` in `tools`. Make `mcp_server_name` equal to the `name` you gave the server.